`response.parse()` turns a raw response from the Python SDK's `AnthropicAWS` client (in beta, for Claude Platform on AWS) into the message, with its output in `message.content`. The raw response comes from `client.messages.with_raw_response.create(...)`, and its headers hold the AWS request ID and the Anthropic request ID.

```python
from anthropic import AnthropicAWS

client = AnthropicAWS()

response = client.messages.with_raw_response.create(
    model="claude-opus-5-6",
    max_tokens=1024,
    messages=[{"role": "user", "content": "Name three rivers."}],
)

print(response.headers.get("x-amzn-requestid"))  # AWS request ID
print(response.headers.get("request-id"))  # Anthropic request ID

message = response.parse()
print(message.content)
```